**Q: Once I've scored a project's risks with the bio-research plugin's risk assessment skill, are the scores fixed? And is it worth scoring more than one idea?**

The scores can move. Under "Risk Can Change," Anthropic's skill notes that technical assumptions, meaning those about whether the technology can do what is needed, may improve as methods advance, and it tells you to build that into your planning. Assumptions about biological reality differ, since the skill says those won't change during the project. On your second question, the answer is yes. The principle "Compare Risk Profiles" recommends evaluating multiple projects in parallel so that you can set their risk profiles side by side and make better choices.